Choices about typography, color, spacing, layouts and components are visual design decisions. A user can explore them in a playground, a single HTML file with interactive controls, a live preview and a prompt to copy back into Claude. For this type of playground, the Playground plugin in Anthropic's claude-plugins-official repository supplies a template called design-playground.